ASCII letters, digits, hyphens and underscores in a short string make a safe server name for the MCP connector on Claude Sonnet 5.6. Three kinds of name draw a 400 error from that model: an empty one, an overly long one, and one containing an unsupported character. Read the error text to see the exact limits. A host-and-port label fails because of its colon, as `localhost:8080` does, while `example-mcp` can stay as it is.